**`Anthropic::BaseModel` as an input schema**

`Anthropic::BaseModel` is the parent class for input schemas in the Anthropic Ruby SDK. An input schema is a structured data class: you subclass `Anthropic::BaseModel` and declare its fields in the class body. These classes serve two features, tools and structured outputs, so the same style of definition covers both.

```ruby
class GetWeatherInput < Anthropic::BaseModel
  required :location, String, doc: "The city and state, e.g. San Francisco, CA"
  optional :unit, Anthropic::EnumOf[:celsius, :fahrenheit], doc: "Temperature unit"
end
```